"Don't let infrastructure slow down your agent build," Anthropic's article of December 14, 2026, describes how historical business data becomes eval examples for an agent. The data is labeled and transformed according to pre-defined schemas, often with input and feedback from subject matter experts. When the agent runs on these examples, the article says to hide each case's resolution, along with anything recorded after it, so that the agent can't look up the answer.